# Worked example: four probes through a two-tier Claude cost grid

A team is moving a Claude API app to a newer model generation and wants lower cost at equal or better quality, measured by its own eval. The candidates form a grid. Rows are model tiers, strongest on top, and columns are effort levels, low on the left. A cell passes if its score clears a quality floor fixed in advance. The costs below are invented for illustration.

The search follows a staircase. It enters at the highest cost-plausible new-generation tier at low effort, goes down a tier on a pass, goes right on a fail, and prunes by the cost of the incumbent, the cell currently in the lead. The frontier tier's low cell waits above the grid as an on-fail extension. The old model at low effort sits below it as the round-0 diagnostic.

1. **Upper tier, low: clear fail.** Lower tiers at low effort are presumed to fail too (tier monotonicity). The walk steps right.
2. **Upper tier, medium: clear pass at $0.40 per task.** This cell becomes the incumbent, so c* = $0.40. The rest of the row is dropped, and only cells projected under c* remain eligible.
3. **Lower tier, low, projected $0.15: clear fail.** After a fail-then-pass, next-tier-down cells under c* may still be probed. This overlap is the walk's only branch point.
4. **Lower tier, medium, projected $0.30: clear fail.** With an incumbent in place, rightward steps stop after one or two notches, since quality is only weakly monotone in effort.

The lower tier's high cell projects at $0.45 and is never run. No unprobed cell projects under $0.40, and the upper tier's passing price is nowhere near the frontier extension's, so that upward probe is not triggered. The search ends with upper tier, medium.